Say a developer has Claude summarize Portuguese survey answers in German. Two additions to the prompt help. Telling Claude that the input is Portuguese and the output should be German improves reliability, even though Claude can detect the target language on its own. Requesting "idiomatic speech as if it were a native speaker" aims at more fluent German. Both additions come under clear language context, the first of the multilingual best practices for Claude.